`platform_file_deleted` is the activity type under which the Compliance API's Activity Feed logs a Claude Files API deletion, meaning a `DELETE /v1/files/{file_id}` request. It has two siblings. `platform_file_uploaded` stands for an upload through `POST /v1/files`, and `platform_file_content_downloaded` stands for a content download through `GET /v1/files/{file_id}/content`. The feed writes these entries for operations made from the Claude Console, a CLI sign-in or a Developer API key, and only during periods when the organization's Compliance API is on.